Personal cloud environments in Claude Code on the web can be turned off by Owners on Team and Enterprise plans. With them off, members can start new sessions only in environments that are shared with the organization. Anthropic added this control the week of December 14–18, 2026, listing it among its updates for admins.